**Q: I've run support teams for years, and handing a problem to engineering is where details always get lost. What does Claude's Customer Support plugin put into that handoff?**

It includes three things: full context, reproduction steps and business impact. When an issue needs engineering or product attention, the Customer Support plugin for Claude packages these into an escalation. The command is `/escalate`, which builds what the plugin calls an escalation brief. An engineer or product team member receiving such a brief gets the background of the issue, the steps to reproduce it and an account of how it affects the business.